**Keeping admins as the only source of Claude skills**

Some organizations want employees to use skills and plugins in Claude without authoring or circulating any of their own. The configuration leaves Skills On while switching User-created skills, Skill sharing and Publishing all to Off in Organization settings. Nobody outside the admin group can build a personal skill, hand one to a peer or send one to the whole organization. This governance posture, where admins supply and users consume, is named "Admin curated".